One AWS CLI command covers both directions when a platform on Amazon Bedrock starts or ends Enterprise Frontier Safeguards (EFS), Anthropic's customer-controlled retention feature, for an end customer. It acts on that customer's Bedrock project alone. Ending EFS has a consequence to plan for: a 400 error can follow for any request still pointing at the project. The command is `put-trusted-access-program-project-enrollment`, shown here switching EFS off; `--opt-in enabled` switches it on.

```bash
aws bedrock put-trusted-access-program-project-enrollment \
  --program-identifier anthropic-efs \
  --project-identifier "$PROJECT_ID" \
  --opt-in disabled \
  --region us-east-1
```